# Timeline: reading events around a rollout

This illustrative sequence applies the `incident-investigate` checklist from Anthropic's claude-tag-oncall plugin to a deploy followed by an alert. The two clock times come from the checklist's own example.

**Before ordering anything.** The investigator confirms that the dashboard, the alert, the deploy tool and the chat are being read in the same timezone. A one-hour offset between any of them can make an unrelated event appear to come "just before" the trouble.

**14:08.** The marker reads "Deployed at 14:08". That may be only the moment the rollout started.

**14:20.** The last pod may not have flipped until now. Because the marker can mislead in this way, onset is placed against the share of traffic served by each version over time.

**Exactly at the deploy.** Suppose a failure ratio steps from nothing to the alert level and then holds flat. That shape can come from new instrumentation counting failures that the old build was already producing silently. The investigator checks whether the metric had any data before the rollout, and does so before using the word regression.

**During the response.** Suppose a responder edits a config value by hand. The edit buys time only until deployment automation next applies its template.

**Within hours.** The hand-applied change is gone. The usual explanation is that the automation re-applied its template over the edit. A fix that lasts has to be made in the template itself.